**Q: Is there a Claude plugin for looking up prayer times at a mosque near me?**

A: Yes. Masjidbox is a plugin listed in the Claude marketplace that finds a masjid (mosque), either by its name or near a place that you give. Once it has found the masjid, it can read that masjid's prayer times, its jumu'ah (Friday prayer) times, its details or the donation campaign that it runs. The plugin is read-only, so it looks information up and reports it without changing anything. You do not need an account to use it.